Nine to eleven digits is the length of a Zoom meeting number that a web page can look for when someone pastes a whole invite link instead of typing the number. Inside an `input` listener on the meeting number field, the pasted value first goes through a `replace` that removes non-digit characters, and the regex `/([0-9]{9,11})/` then captures the number:

```javascript
let meetingNumber = e.target.value.replace(/([^0-9])+/i, '');
if (meetingNumber.match(/([0-9]{9,11})/)) {
  meetingNumber = meetingNumber.match(/([0-9]{9,11})/)[1];
}
```

This is the "Extract Meeting Number from Invite Link" helper of the `zoom-meeting-sdk-web` skill in the partner-built Zoom plugin.